**Letting an agent read shared notes without editing them**

Hana edits a cooking magazine and keeps curated style notes that a scheduled proofreading agent consults. She wants the agent to read them but never change them, and so far she has relied on a polite request in the prompt.

A Claude Managed Agents deployment (beta) can enforce this through its `memory_store` resource, which attaches a memory store to each session created from the deployment. The store is identified by `memory_store_id` (`memstore_...`) and must belong to the caller's organization and workspace. The `access` field defaults to `read_write`, so omitting it leaves the store writable. Setting `read_only` mounts the store as a read-only filesystem.

In the body of `POST /v1/deployments`:

```json
"resources": [
  {
    "type": "memory_store",
    "memory_store_id": "memstore_example123",
    "access": "read_only"
  }
]
```